**Finding out which MCP clients implement client credentials**

Before building a server-to-server integration on the Model Context Protocol (MCP), a developer needs to know whether the intended client implements the OAuth Client Credentials extension, the feature that brings the OAuth 2.0 client credentials flow to MCP. The answer differs among clients, so it has to be looked up for the one being used. Up-to-date implementation status for the extension, covering the range of MCP clients, is given in the MCP client matrix.